**Q: I've always thought of MCP as stateful, where the server remembers what happened earlier on the connection. Is that right for 2026-07-28?**

No. The Model Context Protocol (MCP), as defined in specification 2026-07-28, is a stateless protocol. All the information needed to process a request is contained in the request itself, and a server processes each request independently.

No state should be inferred from previous requests, even when they arrived on the same connection or stream. If a client sends two requests in a row over one connection, the server handles the second using what the second request contains. When state does need to span several requests, as with a long-running task, it MUST be referenced by an explicit identifier that the client passes on each request.